**One round where the conversation cache is not read**

In the anthropics/commerce-agents reference agents, one round misses on the messages span while the tool and system spans keep hitting, and the shopping and merchant loops place no rolling marker (the breakpoint on the newest persisted message) there. The reason given by the commerce-prompt-caching skill is that `tool_choice` keys the messages span, so an entry written under `none` is one that no `auto` round reads. The round in question is the capped last one, sent with `tool_choice: none`.